A machine learning researcher studying the road trip planner in anthropics/claude-quickstarts asks whether the agent that critiques itineraries should be allowed to check facts on its own. In this quickstart it may not. The reviewer, an Opus agent running as a session thread, stays tool-free. Its toolset is deny-by-default, and its prompt says the same:

```yaml
default_config: {enabled: false}
```

The project's CLAUDE.md gives three reasons. The review must come from the draft alone. A poisoned draft must have no tool to reach when the reviewer reads it. And the rail in the UI must not fill with a second agent's curl calls. Anyone editing the reviewer keeps both the toolset setting and the prompt wording in place.